**Both beta headers for changing tools mid-conversation accept `tool_addition`, so they're interchangeable, right?**

They overlap, but one does less. With Claude's `mid-conversation-tool-changes-2026-07-01` header you can send `tool_addition` and `tool_removal` blocks on a system message, and they name tools by reference only, as in `{"type": "tool_reference", "name": "get_forecast"}`. A tool added that way must already be declared in `tools[]`. The header gives you no means of altering a tool under its existing name. Redefinition needs `inline-tools-2026-09-15`, where a `tool_addition` can carry a full `tool_definition`, and without that beta no block can do it. On Bedrock Mantle and Vertex, the by-reference header is the only one offered. Neither header works with Claude Sonnet 5.